An application that reaches Claude through Amazon's cloud and needs tool input fragments with less delay can get them on Claude Platform on AWS, Amazon Bedrock (bedrock-runtime), or Amazon Bedrock. All three let a streaming Messages API request receive unbuffered, unvalidated tool input from any Claude model. Setting `eager_input_streaming` to `true` on a user-defined tool enables it, and the feature's name is fine-grained tool streaming.